No account writes, uploads or spend: that is the boundary stated on the Claude marketplace listing for a LinkedIn Ads auditing plugin from Automations.app. Twelve skills make up the plugin, and the listing calls all 12 of them evidence-first and read-only. The plugin is LinkedIn Ads Optimizer – Automations.app, which examines LinkedIn Ads in Campaign Manager.